A freelance translator uses AI tools from several companies, depending on the client. She would like to understand the technology better but worries that lessons from one vendor will only teach that vendor's product.

Claude Academy, Anthropic's educational resource for learning to use AI, covers both kinds of material. According to Anthropic's post of August 20, 2026, it offers learning about how to use Claude, and it also offers product- and model-agnostic learning, meaning lessons that are not tied to one product or model. Anthropic said all of the materials are designed to be broadly accessible, giving access to the most current information on how to work with AI and how AI works. Its reason for including the agnostic material is to democratize key information about a technology it expects to have a wide-ranging impact on the world.